# Decision guide: WebSockets or webhooks for Zoom events

The `setup-zoom-websockets` skill, part of the partner-built Zoom plugin for Claude in Anthropic's knowledge-work-plugins repository, gives criteria for choosing how an application receives Zoom events. The skill treats itself as background reference for persistent event streams: Claude is told to prefer workflow routing first, and to consult the file when WebSockets are plausibly better than webhooks. Phrases such as "low latency zoom events", "persistent zoom events" and "websocket event subscription" are among its triggers, along with "zoom websockets" and "zoom websocket connection".

**First, note who connects to whom.** With WebSockets the model is pull: your application connects to Zoom directly, and no endpoint is exposed. With webhooks the model is push: Zoom connects to you, and your endpoint requires validation and IP whitelisting.

**Conditions that point to WebSockets:**

1. Are real-time, low-latency updates critical?
2. Is security paramount, as in banking, healthcare or finance?
3. Do you want to avoid exposing a public endpoint?
4. Do you need bidirectional communication?

A yes to any of these matches a case in which the skill recommends WebSockets.

**Conditions that point to webhooks:**

1. Do you prefer a simpler setup?
2. Will there be only a small number of event notifications?
3. Do you already have HTTP infrastructure?

These are the three cases in which the skill recommends webhooks.

For example, a team that already runs HTTP services and expects few notifications meets two of the webhook conditions. A team that must react in real time and won't publish an endpoint meets two of the WebSocket conditions.